`healthcare.md`, the Zoom Healthcare API reference in the rest-api skill of the partner-built Zoom plugin for Claude, states that its endpoint methods and paths are generated from the official Zoom API Hub `paths` object. The file is meant for endpoint discovery and inventory. It points to `../examples/`, the skill's examples folder, for orchestration patterns, and warns that this folder is not canonical for path names. The plugin is in Anthropic's knowledge-work-plugins repository.